# How to trace an OAuth app's history with the Claude Compliance API

The activity feed at `GET /v1/compliance/activities` follows an OAuth app through three activity types: `platform_oauth_app_created`, `platform_oauth_app_updated` and `platform_oauth_app_revoked`.

**1. Request those types.** Pass them in the `activity_types[]` filter, which cannot be combined with `exclude_activity_types[]`.

```
GET /v1/compliance/activities?activity_types[]=platform_oauth_app_created&activity_types[]=platform_oauth_app_updated&activity_types[]=platform_oauth_app_revoked
```

**2. Read every page.** A page can hold fewer than `limit` activities while `has_more` is still `true`, so continue until `has_more` is `false`.

**3. Group by app.** All three types have a required `oauth_app_id` field containing the app's tagged ID, which ties the records for one app together.

**4. Expand the updates.** A `platform_oauth_app_updated` record may include an `updates` array. Each entry has a `type` that names the app field that changed, plus two strings, `previous_value` and `current_value`. In Python:

```python
def changes(activity):
    for u in activity.get("updates") or []:
        yield u["type"], u["previous_value"], u["current_value"]
```

The fallback to an empty list matters because `updates` is optional.

**5. Handle all fourteen `type` values.** An entry's `type` is one of:

- `apple_ios_attestation_environment`
- `apple_ios_bundles`
- `client_federation_rule_id`
- `display_name`
- `homepage_uri`
- `logo_image_sha256`
- `logo_uri`
- `name`
- `redirect_uris`
- `scopes`
- `status`
- `unspecified`
- `user_restrictions`
- `verification_status`

`name` and `display_name` are separate values, and so are `logo_uri` and `logo_image_sha256`, so a report that labels changes needs a row for each one. The entry-level `type` is distinct from the activity's own `type`, which is `platform_oauth_app_updated` for all of these records.